An organization's plugin that is left in Claude Code's `user` tier will find that its hook on the collector telemetry stream does not run, exactly like a hook from a plugin that a person installed. Records with `to` set to `collector` skip that tier entirely, no matter who configured the collector or which plugin produced the record, so only the organization's tiers and the built-ins shape what the exporter receives. This handling of `telemetry.log` applies wherever the sec-default mod is seated.